A training lead is asked to give a group of writers one polished, company-only place to learn AI techniques, and expects weeks of work. Tim B., Principal AI Technical Specialist at HubSpot, had that job for HubSpot's blog team: an internal AI enablement hub with walkthroughs, prompt frameworks, Loom tutorials, and a polished UI. He said such a project normally takes weeks of wrangling across HubSpot's scattered doc infrastructure. He built it instead as a Claude artifact on HubSpot's enterprise plan, gated to HubSpot by default, using skills he built and iterated on in a single Claude Cowork session. By his account, the full V1 took about 3 hours.